# Operator's log: one week with a documentation helper on Claude Fable 5.1

**Monday.** A user pasted a script and asked, "Does this program compile without errors?" The request was blocked by a safety classifier even though it was harmless. Compile-check phrasing is a known contributor to such false positives on Claude Fable 5.1. I changed our suggested question to "Are there any bugs in this program?"

**Tuesday.** The script turned out to be in a lesser-known language, which also makes mistaken blocks more likely. The model now has access to that language's documentation, so it has context on what the language is and how it works.

**Wednesday.** I audited our tools. One of them returns file contents as base64-encoded data straight into the model's context. Output of that kind can trigger false positives, and the fix Anthropic recommends is to remove the tool. I removed it.

**Thursday.** A different problem appeared. We run at `low` effort, and the helper described a developer tool from memory without searching. I added Anthropic's search nudge to the system prompt. Its idea is that knowing a name differs from knowing that name's current state, so the name is what needs verifying. It covers names the model cannot confidently place and names from fields that shift within months, such as AI models and developer tools. Some background on the name is no exemption, since partial knowledge is what lends an outdated answer its authority.

**Friday.** When reading search calls, I check against this clause of the nudge:

```text
search before answering, and include the name as the user wrote it in at least one query alongside any reformulations
```

Two things have to hold: the search precedes the answer, and at least one query keeps the user's own spelling, whatever rephrased queries run beside it.